**A few results in last night's Claude batch stopped partway through their server-tool work. What do I send to pick them back up?**

Look for `stop_reason: "pause_turn"` on those Message Batches API results, which marks a turn that did not complete. How you continue depends on the original request:

1. **Standard request:** submit the paused assistant content in a follow-up request, exactly as the `pause_turn` continuation pattern shows. That follow-up can go into another batch or be sent synchronously.
2. **Request with Resumable Messages enabled (beta):** continue it in a later batch, and send the result's resumption token together with the paused content.

In the second case, resume promptly, since the token can expire soon after the batch ends.